**Q: What goes in an intent.md template, and who owns it?**

A: Anthropic's AI-native SDLC playbook says the template for intent.md, the proto-spec that records an idea, can be encoded as a skill for Claude. A technical team member sets that skill up and a lead signs it off. The template can cover the problem, the proposed outcome, affected users and systems, constraints, and open questions. The playbook's own example, about claims status self-service, uses this title and these headings:

```markdown
# Intent: claims status self-service
## Problem
## Proposed outcome
## Affected users and systems
## Constraints
## Open questions
```